Captions, music tracks, watermarks, graphics, comments, breaks and B-roll (supporting shots) each have a matching tool name in one Claude marketplace plugin for interview footage. The names share the `add_` prefix: `add_captions`, `add_music_track`, `add_watermark`, `add_graphic`, `add_comment`, `add_break` and `add_brolls`. That makes seven such tools, and all of them appear in the tool list of the Eddie AI plugin.